`example_get_user` fetches one user by ID in the mcp-builder skill's example for MCP (Model Context Protocol) TypeScript SDK v2, published by Anthropic. It declares the Zod schema `UserSchema` as its `outputSchema`, encodes the ID in the request path, and returns the parsed user as `structuredContent` and as JSON text. Its annotations match those of `example_search_users`.

```typescript
  outputSchema: UserSchema,
  annotations: { readOnlyHint: true, destructiveHint: false, idempotentHint: true, openWorldHint: true }
},
async ({ user_id }, ctx) => {
  const raw = await apiRequest<unknown>(`users/${encodeURIComponent(user_id)}`, {}, ctx.mcpReq.signal);
  const user = UserSchema.parse(raw);
  return {
    content: [{ type: "text", text: JSON.stringify(user, null, 2) }],
    structuredContent: user
  };
}
```